A podcast hosting service has labeled and tainted three Kubernetes nodes for agents that clean up transcript files. Its cluster sits outside GKE and supports neither gVisor nor Kata. The developer now needs the object that tells self-hosted Claude Managed Agents sandbox pods to start as ordinary containers on those three nodes.

That object is a Kubernetes RuntimeClass, which selects both runtime and nodes. For `runc`, the standard container runtime, he saves this as `runc.yaml`:

```yaml
apiVersion: node.k8s.io/v1
kind: RuntimeClass
metadata:
  name: runc
handler: runc
scheduling:
  nodeSelector:
    cma.anthropic.com/sandbox-node: "true"
  tolerations:
    - key: cma.anthropic.com/sandbox-node
      operator: Equal
      value: "true"
      effect: NoSchedule
```

He applies it with:

```bash
kubectl apply -f runc.yaml
```

The `nodeSelector` matches the label `cma.anthropic.com/sandbox-node=true`, and the toleration matches the taint `cma.anthropic.com/sandbox-node=true:NoSchedule` on the reserved nodes.